Decide in advance what your application will do with a request that Claude Opus 5.6 refuses, and have a fallback configured for it. A team upgrading from Claude Opus 5.5, whose thinking and tool choice settings carry over, still has this work to do, and so does a team on Claude Sonnet 5.6. In the migration checklist for Messages API code, the item is planning for refusals and setting up a fallback, and it covers all starting models.